**Q: What did Anthropic say in 2023 about tailoring Claude to a company's own data on Amazon Bedrock?**

In its September 28, 2023 announcement of Claude's general availability on Amazon Bedrock, Anthropic noted that it had recently shared plans to offer secure customization and fine-tuning of Claude models through the service. The offering was stated in the future tense, as something Anthropic would provide. Anthropic said the technique optimizes Claude's performance with the expert knowledge and proprietary data of Amazon Web Services (AWS) customers. The stated purpose was to drive more relevant results while limiting the potential for harmful outputs.